A loop may run a click successfully and still see its following Messages API request refused. This happens with the computer use toolset (`computer_toolset_20260801`) when the response also contained, say, a `screenshot` call, and the code looked at the first `tool_use` block alone. The second block has no `tool_result`, and a batch (several calls in one response) must be answered in full, including blocks skipped after a failure. The rejection for an unanswered block is an `invalid_request_error`.